**Something went wrong around our self-hosted Claude Managed Agents upgrade and the on-call instinct is "revert now." Good instinct?**

That depends on what went wrong. If the upgrade itself failed, troubleshoot it first, since you might still be able to finish it. A rollback, which returns you from the new release to the one you ran before, is meant for an upgrade that causes a problem you can't fix. Check one more thing before anyone reverts: whether the deployment uses workload authorization grants. Grants have their own rollback rules that you should read first, because rolling back can lose the grants' credentials or bring back access that you had removed.